**Q: Am I right that the dcf-model skill favors a growing-perpetuity terminal value, and that growth has to stay below the discount rate?**

Yes on both counts. In Anthropic's anthropics/financial-services repository, the dcf-model skill marks the perpetuity growth method as the preferred way to calculate terminal value, the value of cash flows beyond the forecast years. The final year's free cash flow (FCF) is grown once, then divided by the gap between WACC (the weighted average cost of capital, used as the discount rate) and the terminal growth rate:

```
Terminal FCF = Final Year FCF × (1 + Terminal Growth Rate)
Terminal Value = Terminal FCF / (WACC - Terminal Growth Rate)
```

The skill calls it a critical constraint that terminal growth be less than WACC, because otherwise the value is infinite.